Notion's Meeting Intelligence skill follows five steps in the workflow Anthropic described on December 19, 2025, alternating with a Notion connection over the Model Context Protocol (MCP). The skill identifies relevant pages to search, including projects, previous meetings and stakeholder info (discovery). The MCP connection searches and retrieves content from Notion. The skill structures two documents, an internal pre-read and an external agenda (orchestration). The MCP connection saves both to Notion, organized and linked. Finally, the skill ensures the outputs match formatting standards (performance).